**Versions 0.95.0 and 0.104.0: Managed Agents features in the TypeScript SDK**

Version 0.95.0 of the Anthropic TypeScript SDK, dated 2026-05-06, added four Claude Managed Agents capabilities: multiagents, outcomes, webhooks and vault validation. Version 0.104.0, dated 2026-06-09, added two more, namely deployments and environment variable credentials. Both releases built on the Managed Agents support that version 0.86.0 had introduced on 2026-04-08.